**Turning Y, U and V samples into RGB with integers**

The coefficients 298, 409, 100, 208 and 516 turn a YUV420 sample into RGB without floating point. With C = Y − 16, D = U − 128 and E = V − 128, red is (298*C + 409*E + 128) >> 8, green is (298*C − 100*D − 208*E + 128) >> 8, and blue is (298*C + 516*D + 128) >> 8. Each result is then clamped to [0, 255]:

```cpp
R = (R < 0) ? 0 : (R > 255) ? 255 : R;
```

The Zoom plugin's `video-sdk/windows` skill labels this conversion ITU-R BT.601.